`display_name` and `provider_config` are the arguments passed to `client.beta.organization.external_storage.create` in the Anthropic Python SDK to register a Google Cloud bucket for Enterprise Frontier Safeguards (beta) customer-owned storage:

```python
client = anthropic.Anthropic()

storage = client.beta.organization.external_storage.create(
    display_name="Claude retention",
    provider_config={
        "type": "gcp",
        "project_number": "123456789012",
        "bucket_name": "acme-claude-retention",
        "region": "us-east5",
    },
)
```

What comes back is Anthropic's record of the bucket. Its `type` is `external_storage`, its `status.type` is `pending_configuration`, and `setup_template_version` is null. Later setup steps use its `id`, which looks like `estrg_01SDCCSbTxrXDpWc1phhtcfK`.